Valuation occupies pages 31-34 of the initiating-coverage report template in Anthropic's financial-services repository. Its charts begin with two based on DCF (discounted cash flow): a sensitivity analysis drawn as a heat map and a waterfall running from the present value of cash flows to equity value. Next come a trading comps scatter plot of growth vs. multiple for comparable companies and peer valuation multiples as a grouped bar chart. The list ends with a valuation football field, which is a range chart, and price target scenarios drawn as bars with upside and downside.